# Team conventions: verifying Managed Agents webhook deliveries

Every webhook that Claude Managed Agents sends to a server is signed with an HMAC, a keyed signature that the receiver checks with a shared secret. These four rules apply to any service of ours that accepts such deliveries. The reference call, in Python with Flask, is:

```python
event = client.beta.webhooks.unwrap(
    request.get_data(as_text=True),
    headers=dict(request.headers),
)
```

**Rule 1: the SDK verifies, and we do not.** `client.beta.webhooks.unwrap()` validates the signature, rejects anything older than roughly 5 minutes and yields the parsed event. Services in other languages look up the `beta.webhooks.unwrap` binding of their own SDK. Hand-written verification is not merged.

**Rule 2: the body goes in raw.** A framework that parses JSON and serializes it again produces different bytes, and the signature check then fails. Flask's `.get_json()` and Express's `.json()` both have this effect. The first argument above shows the Flask way to obtain the original body.

**Rule 3: headers are forwarded as received.** Each delivery has three signature-related headers: `webhook-id`, `webhook-timestamp` and `webhook-signature`. Nothing may change them on the way to `unwrap()`. Code that looks for one header named `X-Webhook-Signature` is written against a format that Managed Agents does not use.

**Rule 4: the secret lives in one environment variable.** The `whsec_` signing secret appears a single time, when the endpoint is created, and whoever creates the endpoint stores it at that moment. Deployments expose it as `ANTHROPIC_WEBHOOK_SIGNING_KEY`, where the SDK looks for it. A Python client made with `anthropic.Anthropic()` picks it up with no further arguments.